Linking a finished content scan to a version record runs into a trap in Claude Enterprise. The Compliance API Activity Feed event `claude_plugin_security_scan_completed` includes a value that sounds like a version reference, but it is not a version ID, and a Plugins API plugin version has no field that matches it. Comparing it against version objects is the wrong approach. The value in question is `plugin_version`.